**How to start a run of trade-study-report**

These steps cover the opening of the trade-study-report skill in the Claude for Manufacturing plugin, from setup through loading results. The skill turns a matrix of design options, criteria, weights and scores into a ranked comparison and a memo.

**1. Find the plant setup.** The skill tells Claude to do this first, working from the task's own folder and never using `cd` to enter the plugin:

```
python3 -I <this skill's folder>/../../shared/scripts/plant_setup.py find
```

Claude then carries out the `setup_page_first` step, reads the profile at `profile_path`, and reads any rate at `rates_path`.

**2. Gather the inputs.** The matrix can be an Excel or Word file, or it can be defined in conversation. Alongside it come the analysis results for each option, a requirements and constraints document from Microsoft 365, and prior trade studies, which supply format and precedent. The plant's memo template sits under `## Plant context`, captured when the `onboarding` skill ran. Cost per option is NetSuite standard cost, Infor M3 last purchase price, or an estimate.

**3. Load and check the matrix (Step 1).** Two checks apply: the weights must sum to 100, and each option must have a score for each criterion. Any gap is reported. An unscored cell counts as a finding, so it is neither treated as a zero nor filled with a guess.

**4. Ingest the results (Step 2).** Each analysis result is mapped to its criterion and option, with the source document cited for every score. If the results come from a `design-space-explore` variant manifest, the scores are read from each variant's `properties` and `analysis_results`. Numbers the manifest already computed are never re-derived, and analyses the skill doesn't perform are never re-run.